Files named `prompt_v7_final.txt` and `prompt_v8_really_final.txt` are how a meal-kit company tracks revisions of its Claude cooking helper. The developers want a dependable way to refer to one particular revision.

Defining the helper with the `anthropic_beta_agent` resource in the Anthropic Terraform provider (beta) gives them that. An agent bundles a model, a system prompt and tools, and Claude Managed Agents versions it on the server: every change publishes a new version. The resource exports a `version` attribute for pinning, which the team can expose like any other Terraform value. For an agent resource labeled `assistant`:

```hcl
output "agent_version" {
  value = anthropic_beta_agent.assistant.version
}
```

A reworded prompt, a different model or an adjusted tool list each counts as a change. The organization must have access to Claude Managed Agents to create this resource.